# `inference_geo` in a Message Batch request

`inference_geo` is an optional parameter, a string or null, in the `params` of a request sent to `POST /v1/messages/batches` in the Claude Message Batches API. It specifies the geographic region used for inference processing of that request. If the request does not specify it, the workspace's `default_inference_geo` is used.